**`BrowserClickTarget` (Claude Messages API browser toolset)**

`BrowserClickTarget` says where a browser action in the Claude Messages API should act, and it is either a `BrowserCoordinateTarget` or a `BrowserRefTarget` (an element reference). The coordinate form has `type: "coordinate"`, with `x` counting pixels from the viewport's left edge and `y` counting pixels from its top edge. Both numbers have a minimum of 0 and use the same frame as a full-viewport screenshot.

```json
{"type": "coordinate", "x": 320, "y": 180}
```